**Plugin skills declared with `"skills": ["./"]`**

A Claude Code plugin can declare a skill like this:

```json
"skills": ["./"]
```

Since version 2.1.94, a skill declared this way takes its invocation name from the `name` in its frontmatter instead of from the directory basename. As a result, the skill has a stable name across install methods.